**Q: Which automation scenarios does the Claude Code Action solutions guide cover?**

There are eight, listed in the table of contents of `docs/solutions.md` in the anthropics/claude-code-action repository:

1. Automatic PR code review
2. Reviewing only specific file paths
3. Reviewing PRs from external contributors
4. A custom PR review checklist
5. Scheduled repository maintenance
6. Issue auto-triage and labeling
7. Documentation sync on API changes
8. Security-focused PR reviews

Five of the eight concern reviewing pull requests (PRs). The remaining three deal with maintenance on a schedule, sorting and labeling issues, and keeping documentation in step with API changes. The guide presents each as a ready-to-use solution with working examples, configuration details and expected outcomes.